**WebFetch errors in cloud sessions**

WebFetch, a Claude Code tool, received clearer errors for cloud sessions in version 2.1.312, released October 27, 2026. The improvement covered hosts that do not resolve. Such a failure was changed to be explained as the host possibly being outside the allowed network domains, so that Claude names the host to allow.